**Salesforce dev productivity with Claude Code: numbers?**

Anthropic's Salesforce case study, originally published Oct 26 2026, gave two per-developer figures for the period with Claude Code as the primary AI agent across engineering. Pull requests merged per developer rose 79% over the preceding year. The study said this lifted effective output per developer 151% year over year. These are separate measures: 79% counts merged pull requests, meaning proposed code changes accepted into the codebase, and 151% is what the study calls "effective output." Both are increases per developer, not totals for the whole company, and both are figures that the case study reports.